`for await` appears twice when you consume a streaming tool runner in Claude's TypeScript SDK. The outer loop walks the runner and receives a `messageStream` per turn; the inner loop walks that stream and receives events. The tool runner is the beta helper that executes tools such as `calculateSumTool` (defined earlier) when Claude calls them. The last line logs `await runner`.

```typescript
const client = new Anthropic();
// ...
const runner = client.beta.messages.toolRunner({
  model: "claude-opus-5-6",
  max_tokens: 1024,
  messages: [{ role: "user", content: "What is 15 + 27?" }],
  tools: [calculateSumTool],
  stream: true
});

for await (const messageStream of runner) {
  for await (const event of messageStream) {
    console.log("event:", event);
  }
}

console.log(await runner);
```